Anthropic managed, the default option, provides Claude's most capable models, automated safety monitoring run by Anthropic, and Anthropic-managed storage for Sealed Safety Data (encrypted prompts, responses, and model reasoning). Enterprise Data Controls covers two things on this option. One is the reviewer of Safety Cases, the flagged cases that monitoring finds: either a small, specialized team at Anthropic or your team. The other is the encryption key, which can be Anthropic-managed or yours. A workspace on this storage is not on the Enterprise Frontier Safeguards (EFS) beta.